**`amount` in a Managed Agents `budget` counts cents**

`amount`, found under `budget.max_list_cost` in Claude Managed Agents (beta, header `managed-agents-2026-04-01`), is an integer written as a string and counted in minor units, meaning cents of `USD`. It is not a dollar figure. The string `"2500"` sets a cap of $25.00, and `"500"` sets a cap of $5.

```json
{ "type": "limit", "max_list_cost": { "amount": "500", "currency": "USD" } }
```